A developer calling Claude through Amazon Bedrock (`bedrock-runtime`) requests extended thinking between tool calls by adding a beta name to an array in the JSON request body:

```json
"anthropic_beta": ["interleaved-thinking-2025-05-14"]
```

Five other platforms take this beta regardless of the model and disregard it when it does nothing: Claude Models on Google Cloud in its Anthropic managed and Google managed forms, Claude Platform on AWS, Amazon Bedrock (`bedrock-mantle`), and the Claude API. The array used on `bedrock-runtime` is `anthropic_beta`.